Installers in the field ask a solar company's assistant single questions about panel layouts and inverter sizing. The developer stripped out a grading agent and a retry loop to keep costs down, and now wonders whether letting the assistant consult a second opinion while it is still working breaks the same rule.

It does not. On Claude Managed Agents (beta), the advice for one-question-at-a-time agents targets extra passes over the same answer: rosters of solvers, checkers, voters or auditors that redo or grade it, and client-side re-check loops, additional sessions or model calls. Each such pass multiplies the cost of every answer.

An advisor, which the agent consults mid-turn, is not counted as an extra pass. Adding one is a separate choice that the developer weighs on its own. The assistant still works out each answer itself, with or without an advisor.